Inside a meal-kit company's support backend sits a hand-written wrapper that guesses whether any reserved Claude API throughput is left and picks a code path accordingly. Its author has left, and the current maintainer wants to delete it.

The Messages API already handles that fallback. Its `service_tier` parameter accepts two values, `"auto"` and `"standard_only"`, and defaults to `"auto"`. Under `"auto"`, a request uses Priority Tier capacity (prioritized throughput from an existing commitment) when available and falls back to the organization's other capacity when not. This Python SDK call omits the parameter, so it behaves as `"auto"`:

```python
import anthropic

client = anthropic.Anthropic()

message = client.messages.create(
    model="claude-opus-4-8",
    max_tokens=1024,
    messages=[{"role": "user", "content": "My box arrived without basil."}],
)
```

The other value, `"standard_only"`, uses standard tier capacity alone. `"priority"` is not a request value; it appears in the response's `usage.service_tier`. Service tiers are legacy, and Priority Tier commitments can no longer be purchased.